**When a tag-grouped usage request is not accepted**

A 400 on a token usage query that groups by a tag can have two documented causes: the key belongs to a parent organization, or the organization is unable to use these tags. RBAC groups are also incompatible with tags, whether requested through `group_by[]=rbac_group_id` or filtered with `rbac_group_ids[]`. The date range must respect the limits that apply to `claude_project_id`. All of these rules govern `tags.claude_project[<key>]` and `tags.claude_apps[<key>]` in `group_by[]` on the Claude API's beta Get Token Usage By Dimension endpoint, `GET /v1/organizations/analytics/usage`.